**Two things called a version: memory versions and skill versions**

The word "version" names two separate resources on Claude Platform, and they differ in how they come into being and how they are cleaned up.

A *memory version* belongs to a memory store in Claude Managed Agents. One is recorded per mutation of a memory, it is immutable, and its ID carries the `memver_` prefix. Together these records serve for auditing and rollback. The history is read with `GET /v1/memory_stores/{memory_store_id}/memory_versions` (ListMemoryVersions), which sorts from newest to oldest. Six filters narrow it: `memory_id`, `operation`, `session_id`, `api_key_id`, and the time bounds `created_at_gte` and `created_at_lte`.

A *skill version* belongs to a skill in the Claude Skills API, and a caller makes one on purpose with `POST /v1/skills/{skill_id}/versions` (CreateVersion). A `GET` on that same path is ListVersions. Appending the version gives `/v1/skills/{skill_id}/versions/{version}`, which answers `GET` with GetVersion and `DELETE` with DeleteVersion.

Cleanup shows the contrast most clearly. An unwanted skill version is deleted. An unwanted memory version is redacted through `POST /v1/memory_stores/{memory_store_id}/memory_versions/{version_id}/redact` (RedactMemoryVersion). That call empties `path`, `content`, `content_size_bytes` and `content_sha256` but leaves the actor and timestamps in place.

| | Memory version | Skill version |
| --- | --- | --- |
| Origin | Recorded for each mutation | Created by CreateVersion |
| Path parameter | `{version_id}` | `{version}` |
| Cleanup call | `POST .../redact` | `DELETE` |
| Beta header | `agent-memory-2026-07-22` | None, since the Skills API is out of beta |

On memory store requests, `agent-memory-2026-07-22` replaces the general `managed-agents-2026-04-01` header, and supplying both returns a 400.